An operator learns that one tool sends messages to the wrong recipients and that one instruction encourages risky commands. Both corrections have to reach Claude conversations that are open now, even though those conversations normally keep their last-sent `system` and `tools` so that preserved thinking (replayed thinking blocks) remains valid. The harness adds to the conversation instead of rewriting it. The corrected instruction goes in as an appended system message, and the withdrawn tool is announced with an appended `tool_removal` block.